**`/effort` and the focus shortcut in the VS Code extension**

`/effort`, entered without a level in the Claude Code extension for VS Code, was changed in version 2.1.339 (December 7, 2026) to open the model picker, which has the Effort slider.

```
/effort
```

The release also changed the shortcut that focuses Claude so that it works from the terminal too. On Windows this had a side effect: programs in the terminal no longer receive Alt+Y.